**Q: Is there a switch that stops Claude Code from pasting in `@` files automatically? I tried `CLAUDE_CODE_DISABLE_FILE_MENTIONS` in my project settings and nothing changed.**

The variable is right, but the location is wrong: Claude Code ignores it in project and local settings. Set `CLAUDE_CODE_DISABLE_FILE_MENTIONS=1` in your shell, user settings, or managed settings, and run Claude Code v2.1.299 or later.

```bash
export CLAUDE_CODE_DISABLE_FILE_MENTIONS=1
```

By default, files referenced with `@` are inserted into the prompt without a tool call, so PreToolUse hooks, which run before tool calls, never see them. With the variable set, Claude instead gets the mentioned paths along with a note to read them using its file tools. If Claude does read them, your matching PreToolUse hooks run.